**`provider_config` and its `aws` block**

`provider_config` is a read-only nested attribute on each item of the `anthropic_beta_external_storages` data source in the Anthropic Terraform provider. It contains two nested blocks, `aws` and `gcp`. The `aws` block has three String attributes: `account_id`, the 12-digit ID of the AWS account that owns the bucket; `bucket_name`, the bucket's name without `s3://`; and `region`, the bucket's AWS region.